**Q: New to this, sorry if it's basic. Can the Revolut X plugin in Claude show me my own account, like how much I have and what happened with my orders?**

It can. Checking balances and viewing orders are both part of what the Revolut X plugin, made by Revolut LTD., offers inside Claude. Five tools in its tool list cover this. `get_balances` is the balance tool. For orders there are four: `get_active_orders` for active orders, `get_historical_orders` for past ones, `get_order_fills` for order fills, and `get_order_by_id` for looking up a single order by its ID. You don't need to call these by name, because the plugin is designed to be used through natural language; you ask Claude about your balances or orders on Revolut X in ordinary words.